# Questions about trust in the Managed Agents MCP server

These answers concern the TypeScript MCP server quickstart for Claude Managed Agents in anthropics/claude-quickstarts, whose tools let a frontend Claude drive backend agents in a workspace.

**How do I limit which agents can be reached?**
Name them in `ALLOWED_AGENT_IDS`. After that, `list_agents` fetches those agents alone, while `get_agent` and `create_session` reject every other `agent_id`.

**Can a caller get around the list with a `session_id`?**
Each tool that accepts a `session_id` first retrieves the session and refuses if its agent is unlisted. That happens ahead of any send, interrupt, archive or stream.

**Does a refusal reveal whether an ID is real?**
No, the message is "not available through this server" for existing and nonexistent IDs alike.

**Where is the rule implemented?**
It lives in `src/scope.ts` and nowhere else. `src/tools.ts` applies it according to the scope that a tool declares at registration, and a mismatch between a tool's scope and its schema throws at server startup.

**Is the allowlist the main boundary in production?**
The quickstart recommends making it the second line. The first is a dedicated workspace that contains only the agents the server should serve, with the server's API key taken from that workspace.

**Should the frontend trust what an allowed agent says?**
Its output should be treated as data. `wait_for_idle` and `list_events` pass the backend agent's words to the frontend model, and that agent may have read web pages or repo files. The server wraps the output in a JSON text block and uses fixed strings for its tool descriptions. `list_events` also caps each field at 4,000 characters and each page at 500 events.